`enabled: true` should be set on a Claude Managed Agents web tool only when the job calls for that tool. `web_search` searches the web for information and serves to find pages, while `web_fetch` fetches content from a URL and serves to read one. Sites known in advance belong in `allowed_domains`. These `configs` for `agent_toolset_20260401` suit a job that only reads URLs:

```json
"configs": [
  { "name": "web_fetch", "enabled": true },
  { "name": "web_search", "enabled": false }
]
```